The moment you save `~/.claude/settings.json` with a script configured, Claude Code picks up the change on its own and runs that script for the bar at the bottom of the interface. Before saving, the script has to exist at the path you name, such as `~/.claude/statusline.sh`, and be marked executable with `chmod +x ~/.claude/statusline.sh`. The settings entry that ties it together is `statusLine`, whose `command` holds the path:

```json
{"statusLine": {"type": "command", "command": "~/.claude/statusline.sh"}}
```